**Q: I'm new to the Anthropic Terraform provider. If I look up my organization with it, what information do I actually get back? Just the name?**

You get two values. The `anthropic_organization` data source in the Anthropic Terraform provider (source address `anthropics/anthropic`) exposes `id`, the ID of the Organization, and `name`, the name of the Organization. Both are of type String.

A data source in Terraform reads existing information instead of creating or changing it, and the schema lists both attributes as read-only. You can reference `id` and `name` elsewhere in a configuration, but you cannot set them through this data source.

The provider is public beta, pre-release software, and Anthropic warns that continued development may bring breaking changes that require updates to your configuration.